**How to Create a Managed Agents Memory Store**

A memory store gives a Claude Managed Agents agent a set of text files that persists from one session to the next. The feature is in public beta. These steps create one with the Python SDK.

1. **Check the SDK.** The methods live under `client.beta.memory_stores`. When that attribute doesn't exist on your client, upgrade to the latest SDK release.

2. **Leave the beta header alone.** Memory stores use the `agent-memory-2026-07-22` header, and the SDK attaches it for you on every `client.beta.memory_stores.*` call. Do not supply `managed-agents-2026-04-01` as well, because a memory store request carrying both headers fails with a 400.

3. **Call `create`.**

```python
store = client.beta.memory_stores.create(
    name="User Preferences",
    description="Per-user preferences and project context.",
)
print(store.id)  # memstore_01Hx...
```

4. **Write the description for the right reader.** The `description` text is handed to the agent so that it knows what the store holds. Address it to the model, not to colleagues browsing a list of stores.

5. **Keep the ID.** The value of `store.id` begins with `memstore_` and identifies the store when you later attach it to a session through `resources[]`. That attachment is a session call, so it goes out under `managed-agents-2026-04-01`.

The same operation exists in other SDK languages with their own naming conventions. TypeScript uses camel case, `client.beta.memoryStores.create({...})`, and Go uses `client.Beta.MemoryStores.New(ctx, ...)`.